**The empty object in a streamed `tool_use` block has one job**

The empty object `input: {}` that opens a streamed `tool_use` block on the Claude Messages API marks the block's slot in the response's content array. It does not carry arguments. Building the real value is the job of the deltas that follow, whose `partial_json` field is a string rather than an object. This difference in type between the opening event and the deltas is by design. A client handles it by concatenating the strings and parsing them into the tool's input when the block closes.